**"First run" and "not read" in the Security posture daily check**

Both terms depend on how the Compliance API's Security posture endpoint responds for an organization. The first run is fixed by the `evaluated_at` value in the first 200 you receive; keep a list of these. Not read applies in two cases: the endpoint answered 404, which it does on every run for an organization it does not serve, or the calls kept failing after your retries. Pace requests and handle 429 Too Many Requests responses. Never interpret a failed call as a change.